`MessageCreateParams`, found in `anthropic::types::messages`, describes a Messages request in Anthropic's beta Rust SDK for the Claude API. Its `new` function takes the model, the messages and `max_tokens`, in that order. Pass a reference to `client.messages().create`, await the result, and call `text()` on the reply.

```rust
use anthropic::Client;
use anthropic::types::messages::{MessageCreateParams, MessageParam};

#[tokio::main]
async fn main() -> anthropic::Result<()> {
    let client = Client::from_env()?;
    let params = MessageCreateParams::new(
        "claude-opus-5-6",
        [MessageParam::user("What is the capital of France?")],
        16000, // max_tokens
    );
    let message = client.messages().create(&params).await?;
    println!("{}", message.text());
    Ok(())
}
```